Hana administers Claude for an architecture firm on the Team plan. A project lead asks her why he can't post an open link to his Claude conversation for an outside structural engineer, when he has seen hobbyists post such links online.

His plan explains it. Users on Claude Team and Enterprise plans can't share chats publicly. By default, they can share a chat only with other members of the same organization, so the lead can share with colleagues at the firm but not yet with the engineer.

Hana has a way to help. An admin can allow users to invite specific people outside the organization. Once she allows this, the lead can share the chat with specific people and invite the engineer by email. A public link that anyone can open remains unavailable on both plans.